A building caretaker, chatting with a maintenance assistant about a faulty door, types the master alarm code. Claude repeats it two turns later, and the developer has to wipe it.

On Claude API models with preserved thinking, such as Claude Sonnet 5.6, editing history costs valid thinking, but safety and privacy take priority. The cleanup for a secret or personal data runs like this:

1. Erase the text from the message that holds it and from each message or summary that repeats it.
2. If a compaction block (a summary written by the API) contains it, delete that block and begin from a summary of your own.
3. Delete all `thinking` and `redacted_thinking` blocks that come after the text's first appearance. When it first appeared in `system` or `tools`, that means every one.

The conversation continues without the deleted reasoning.